`ToolUseBlock` is the content block that represents a tool use request in the Python Agent SDK. It is a dataclass with three fields, none of which has a default: `id` is a string, `name` is a string, and `input` is a dictionary with string keys and values of any type. It is one member of the `ContentBlock` union.

```python
@dataclass
class ToolUseBlock:
    id: str
    name: str
    input: dict[str, Any]
```